**I heard Tasklet passed $2.5M in annual recurring revenue less than half a year after launch. Is that right?**

Yes, according to Anthropic's customer case study on Tasklet, the startup whose cloud automation agents run on Claude. The case study reports that Tasklet reached over $2.5M ARR (annual recurring revenue) within five months of launch. It also gives the growth rate at that point as 160% month over month. Both numbers appear in the case study's list of what Tasklet achieved with Claude, and they describe the company as it stood about five months after launching.